To guard against server-side request forgery (SSRF), the proxy of an MCP tunnel restricts where it connects when it forwards requests to an upstream MCP server. MCP tunnels on Claude Platform are in research preview. With no custom allowlist, an address such as one in `10.0.0.0/8` passes, as do addresses in `172.16.0.0/12` and `192.168.0.0/16`, and everything else is refused. These three blocks are the RFC1918 private ranges, and `upstream.allowed_ips` is the setting that replaces them.